**Turning off repeated questions for one private-network site**

A user who works with an internal site in the built-in browser of Claude Desktop on third-party (3P) is asked before every action Claude takes there. In a Code session, or in a task that isn't a thread of a project with a project chat, the user can end those questions for that one site, provided `mcpPersistentAlwaysAllowEnabled` isn't `false`. To do so, open **Settings > Code** or **Settings > Desktop app** and enter the site under **Allowed sites**.